Oracle AI Data Platform Workbench Spark Connectors, the Claude Code plugin, lists nine entries under external systems: PostgreSQL, MySQL/HeatWave, SQL Server, Snowflake, Azure ADLS Gen2, AWS S3, generic REST, custom JDBC and Excel. The plugin's connector skills cover these in addition to its Oracle and OCI data sources.